Fixing a request by editing the original message will not change what Claude does; the correction must go out as a new reply. Starting a different piece of work calls for its own thread, because every top-level message opens a new task. One thing carries across those threads in Claude Tag: the channel notes, where saved corrections are held, are in force for all threads of that channel.